With a downloaded archive on his desk machine and twenty minutes before a meeting, a developer of a car-wash staffing agent wants the shortest path to a running server.

Self-hosted Claude Managed Agents starts under Docker Compose, for development use, in four steps.

First, extract the release archive and move into its `compose` directory. `<archive>` is the archive's name without `.tar.gz`:

```bash
tar -xzf <archive>.tar.gz && cd <archive>/compose
```

Second, create the `.env` file beside `docker-compose.yml`. It carries the stack's secrets, including his Claude API key; a file from an earlier run is kept.

Third, build and start the containers. Fourth, ask the server whether it is ready:

```bash
docker compose up --build -d
curl -s http://127.0.0.1:8400/cma-server/readyz
```

A ready server answers with `"status":"ready"`. A few seconds of `"status":"degraded"` right after start is normal while first checks run.